# State trace: what a Ruby tool runner holds after each call

Following `runner.params` line by line shows how the Ruby SDK's tool runner (beta) manages a conversation with `claude-opus-5-6`. The runner executes tools for Claude, and `GetWeather` is a tool class defined with the SDK helpers.

```ruby
runner = client.beta.messages.tool_runner(
  model: Anthropic::Model::CLAUDE_OPUS_5_6,
  max_tokens: 1024,
  max_iterations: 10,
  tools: [GetWeather.new],
  messages: [{role: "user", content: "What's the weather in San Francisco?"}]
)

message = runner.next_message
runner.feed_messages({role: "user", content: "Also check Boston."})
runner.params.update(max_tokens: 2048)
runner.run_until_finished
```

| After this call | State |
|---|---|
| `tool_runner(...)` | One user message, with `max_tokens` at 1024. |
| `next_message` | One turn has run. Its assistant message and tool result are already in `runner.params[:messages]`. |
| `feed_messages(...)` | The Boston follow-up has been injected. |
| `params.update(...)` | `max_tokens` is 2048, changed in place. |
| `run_until_finished` | The remaining turns run to completion. |

Two details matter when you adapt the code. `feed_messages` takes a splat, so pass the message hashes as arguments and don't wrap them in an array. And nothing in this trace takes over message history, meaning that the runner remains in charge of appending. Reassigning `runner.params[:messages]` has that effect only within an `each_message` or `each_streaming` block.

The trace uses two kinds of mid-loop change. Adjusting the output token limit is something the tool runner allows during the loop. Appending messages is SDK-dependent, as are retrying a turn and editing a tool result before it's first sent, so confirm them before porting this flow to another language. None of these calls shrinks the history. Compacting the conversation does that.